# The body of a Create Agent request

An agent in the Claude API's Managed Agents beta is defined by the JSON sent to `POST /v1/agents` with the header `anthropic-beta: managed-agents-2026-04-01`. The fields of a typical body fall into four groups.

**The model.** The `model` field accepts a plain model string such as `claude-opus-5-5`, or a configuration object. The object form names the model in `id` and sets effort and speed in the same place:

```json
"model": {"id": "claude-opus-5-5", "effort": "high", "speed": "standard"}
```

**Instructions and labels.** The system prompt travels as a string in `system`. Two further strings, `name` and `description`, label the agent, for example "My First Agent" and "A general-purpose starter agent." Key-value pairs of your own go in `metadata`, as in `{"foo": "bar"}`.

**Tools.** The `tools` field is an array. The agent toolset, which covers tools such as write, glob, grep, web_fetch and web_search, is included with one entry. In the starter example that entry holds nothing except its `type`:

```json
"tools": [{"type": "agent_toolset_20260401"}]
```

**Multiagent workflows.** The starter example also switches on multiagent workflows through a nested object. The outer `type` is `multiagent_20261001`, and `workflows` is itself an object whose `type` is `enabled`:

```json
"multiagent": {"type": "multiagent_20261001", "workflows": {"type": "enabled"}}
```

Both the toolset and the multiagent setting use identifiers that end in eight digits, and the digits differ: `20260401` for the toolset and `20261001` for the multiagent object.